**Q: What are the steps from raw documents to answered questions in the Claude Cookbook knowledge graph guide?**

"Knowledge graph construction with Claude" goes through four stages:

1. **Extract.** Structured outputs, which make Claude's response match a schema you define, pull typed entities and subject–predicate–object triples from each document.
2. **Resolve.** Claude-driven entity resolution collapses surface-form variants (different names for one real thing) into canonical nodes. This replaces brittle string-similarity heuristics.
3. **Assemble.** The entities and relations go into an in-memory graph, with entities as nodes and typed relations as edges.
4. **Query.** For a multi-hop question, one that chains several facts, a subgraph is serialized and sent back to Claude to answer from.

The implementation is in Python with the Anthropic SDK.